# The mobile simulator action event in Claude Code telemetry

Claude Code exports events through OpenTelemetry (OTel), and one of them covers work done in the iOS Simulator. Claude Desktop has built-in iOS Simulator tools. When those tools handle an action, such as a tap that Claude asked for, the action is recorded as `claude_code.host.mobile_simulator.action`, whose `event.name` attribute reads `"host.mobile_simulator.action"`. The event requires Claude Code v2.1.213 or later. It is not a complete log of simulator tool calls, because some calls, including ones that Claude Code rejects, never produce it.

## Where the attributes come from

Each record has all the standard attributes, an ISO 8601 `event.timestamp`, and `event.sequence`, a per-process counter for ordering events. Two attributes mark its origin: `event_origin` is `"sdk_host"` and `event_origin_server` is `"ccd_session"`.

Claude Desktop supplies a further group of attributes. Their keys begin with `sdk_host.` and every value is a string. They are present regardless of `OTEL_LOG_TOOL_DETAILS`. Setting that variable to `1` affects a different record, the tool result event, which then includes the tool's arguments, such as typed text and unredacted URLs.

## What was called

Three attributes describe the call:

- `sdk_host.device_platform` is `"ios"` for calls to the iOS Simulator tools.
- `sdk_host.tool_name` gives the tool that the call reached, written as `mcp__<server>__<tool>`, for example `"mcp__Claude_Code_iOS_Simulator__control"`.
- `sdk_host.action` gives the simulator action, for example `"tap"`.

Two values of `sdk_host.action` need care. `"unknown"` appears for some invalid calls, such as a call that names two devices. `"attach"` can appear without Claude having requested it: Claude Desktop may record it when it connects to a simulator for a `launch` call that needs the user's approval.